A tech lead reviews her team's month and finds most hours went to routine, repeating chores, leaving little time for the hard calls. The second principle in "The Claude Code guide for startups" (August 20, 2026), "Automate the tedium," addresses this split. Agents own the mechanical 80% of the lifecycle so that engineers spend their time on the cases that need judgment.

The guide found two patterns among the startups it interviewed. They integrated AI more tightly across the stages of their SDLC, the software development lifecycle, than others did. They also used more purpose-built agents designed to take recurring tasks end-to-end. It said these startups separated themselves by the speed and depth of their adoption. The tech lead can sort her team's work into mechanical and judgment-heavy tasks and treat the recurring mechanical ones as candidates for agents.